After spending ten minutes with a chat window that kept pushing help articles at her instead of answering, a product manager decides her own company's support bot must not work that way. She looks for a vendor that has said plainly what its bot is for.

Fergal Reid, VP of AI at Intercom, stated the goal for Fin, Intercom's Claude-powered AI agent, in Anthropic's case study on the company. "We never wanted to build a deflection engine that would just frustrate a customer and get in their way," he said. "We've always believed that truly resolving customer questions is the better approach to customer support in the long run."

The case study contrasts this with other AI agents, which it says focused on deflecting customer inquiries, while Intercom aimed Fin at resolving them.